# How to read organization join requests from the compliance activity feed

The Compliance API endpoint `GET /v1/compliance/activities` lists activities for the authenticated tenant, and its `activity_types[]` query parameter filters them by type. These steps build a log of requests to join an organization.

**1. Pick the types.** The ones below describe a request and several of its outcomes.

| Type | What happened |
|---|---|
| `org_join_request_created` | A user requested to join an organization |
| `org_join_request_instant_approved` | A join request was instantly approved |
| `org_join_request_dismissed` | An admin dismissed a join request |
| `org_join_requests_bulk_dismissed` | An admin bulk-dismissed join requests |

Note the spelling: the bulk type uses the plural `requests`.

**2. Query and page.**

```
GET /v1/compliance/activities?activity_types[]=org_join_request_created
```

A page can hold fewer than `limit` activities while `has_more` is `true`, so continue until `has_more` is `false`. The filter cannot be combined with `exclude_activity_types[]`.

**3. Read only the common fields.** None of these four types adds fields of its own. Each has an `actor`, plus the optional `type`, `id`, `created_at`, `organization_id` and `organization_uuid`.

**4. Do not assume that other types are equally bare.** If the same job also tracks what members ask to publish, it needs a richer parser. The activity `org_library_submission_created`, written when a member submits one of their own skills or plugins for publication into the organization library, adds `library_submission_id`, `source_plugin_id` for the member's item, `source_plugin_version_id` for the precise version, and `source_kind`, whose values are "plugin", "skill" and "unspecified".